**Decision guide: which mask fields fit an environment variable in Claude Code?**

Claude Code protects no environment variables from sandboxed commands by default. You opt in through `sandbox.credentials.envVars`, an array whose objects each carry a `name` and a `mode`, either `"deny"` or `"mask"`. Once you have picked `"mask"`, the shape of the value decides which optional fields to add.

**The whole value is an opaque secret.** Add neither `extract` nor `decode`. Claude Code replaces the entire value with one sentinel, a placeholder.

**The secret sits inside text that must stay parseable.** Use `extract`, a regular expression with one or more capturing groups. Whatever group 1 captures in each match is masked, and the remainder is untouched. Pair it with `onExtractNoMatch`: the default `"warn"` lets the unmasked variable through on a miss, `"deny"` takes it out of the starting environment, and `"error"` halts sandbox setup until the configuration is corrected.

**The value is a JSON Web Token (JWT) that code decodes.** Set `"decode": "jwt"`. Claude Code verifies that the whole value is a JWT and swaps in a structurally valid fake token, which code can still decode.

**Only some claims of the JWT are secret.** Add `maskClaims`, an array of at least one claim name, alongside `decode`, which it requires. The named top-level payload claims are masked and the others stay readable:

```json
{ "name": "SERVICE_JWT", "mode": "mask", "decode": "jwt", "maskClaims": ["api_key"] }
```

The JWT options have limits to weigh. An entry can't combine `extract` with `decode`, and an entry with `decode` accepts only `"warn"` for `onExtractNoMatch`. A value that fails verification, or a token in which no named claim matches, reaches sandboxed commands unmasked, with a warning.